The plugin browser in the Claude Desktop Code tab is where you find plugins, the reusable packages that extend Claude Code. It opens from the **+** button next to the prompt box in a local or SSH session. The path depends on the entry the menu shows. If you see **Add plugins**, select it. If you see **Plugins**, select that and then **Browse plugins**. When **Browse plugins** is missing, select **Manage plugins**.